Long sessions in Claude Code raise two needs that hooks address; hooks are pieces of logic executed deterministically at lifecycle events. The first is putting critical instructions back in place once the context has been compressed, and the event for that is `PostCompact`. The second is checking a long task deterministically, or prompting Claude to continue working, and the event suited to either of those uses is `Stop`.